**Are the hashes in a consistency proof hex, and does their order mean anything? I was about to load them into a set.**

Keep them as a list. In a consistency proof from the Access Transparency transparency log (beta, Compliance API), `hashes` is an array of base64 strings in RFC 9162 order, and a set would lose that order.

```json
{
  "type": "transparency_log_consistency_proof",
  "hashes": [
    "dGw0aPzu2N0pdc4C5ZAvNIbkXF7J6F9ZQLkPpV6v8Vg=",
    "..."
  ],
  "checkpoint": "axt.anthropic.com/25f6429a-3293-49bf-afed-cb312911554b\n1207\n..."
}
```

The example is shortened. `type` always has the value shown. `checkpoint` is a single string holding the latest signed checkpoint, the one that the proof extends to, and it carries the tree size (1207 here).